**My agent has to look up exact names and IDs in MongoDB Atlas, not fuzzy semantic matches. What pipeline should the tool run?**

Use full-text search with the `$search` stage. The MongoDB Atlas cookbook for Claude Managed Agents does it in one short Python builder:

```python
def build_lexical_pipeline(query, *, limit, search_index=SEARCH_INDEX_NAME) -> list[dict]:
    return [
        {"$search": {"index": search_index, "text": {"query": query, "path": LEXICAL_PATHS}}},
        {"$limit": limit},
        _project_stage(),
    ]
```

The first stage runs a `text` search for `query` against the Atlas Search index, over the fields in `LEXICAL_PATHS`. A separate `$limit` stage caps the result count, and the helper `_project_stage()` supplies the closing `$project` stage. `SEARCH_INDEX_NAME` and `LEXICAL_PATHS` are constants imported from `mongodb_on_cma.config`.